Lucía leads an AI trial that summarizes meeting notes for a construction company. It is going well enough that colleagues keep proposing additions, such as drafting tenders and sorting site reports, and the end date is starting to look doubtful. She does not want to discourage them. Anthropic's Enterprise AI Transformation Guide calls this scope creep, which threatens pilot timelines when teams discover additional applications mid-implementation.

The remedy it advises is discipline: document new ideas in a "next phase" backlog rather than expanding the current scope. The guide gives two reasons, which are that the backlog preserves the integrity of the pilot's timeline and that it ensures good ideas aren't lost. Lucía would write the tender and site report suggestions into that backlog and finish the meeting notes pilot as planned.